Two configurations of a real-estate listing writer, built on the Claude API, sit side by side on a team dashboard, and the only column is the share of test cases passed. The founder cannot pick one, because what she wants to know is what quality she gets for what cost and wait time. Pass rate alone rarely answers that.

An eval, meaning a set of test cases run and scored automatically, should report performance next to quality for every variant, with absolute numbers first: cost and latency beside the pass rate. That makes the quality-vs-cost and quality-vs-latency trade-offs visible instead of implied. Each performance metric also has to reflect the model under test and not the rig around it, so the team should check, for example, that its own retry sleeps are not counted as model latency.